Sorting a mixed export of Claude Enterprise sessions by product starts with the value that names where each one came from. Seeing `claude_code`, `cowork`, `claude_science`, `claude_in_chrome`, or anything that starts with `office_agents` (such as `office_agents/excel`) points to a local session, one from a user's machine, whose Compliance API ID begins `clls_`. Seeing `claude_tag`, `claude_projects`, or `cowork_remote` points to a remote session, whose ID begins `cse_`. The field carrying these values is `product_surface`. Only Cowork, Claude Code, and Claude for Microsoft 365 have stable coverage; the rest is beta.